**From requirement to merge: Claude Code in Medgate's development workflow**

Medgate, a telemedicine provider in Switzerland and Germany, piloted Claude Code for three months with the consulting firm OWT. The solution is built on OWT's development framework, which brings AI into every stage from requirements definition through testing and deployment. Anthropic's case study describes how that looked at four points in the workflow.

The first point was specification. Business analysts used Claude to turn stakeholder requirements into comprehensive technical specifications, with the aim that nothing would be lost in translation between healthcare professionals, compliance teams and developers.

Planning was a second point. Claude Code read through Azure DevOps issues and Jira tickets, produced implementation plans automatically, and divided complex healthcare features into tasks of manageable size.

For implementation, OWT integrated Claude Code into Medgate's core implementation processes. The team used it to convert detailed healthcare specifications into working features, and the case study reports that development time dropped from weeks to days.

Review was the fourth point. When AI speeds up code generation, the development bottleneck moves to review and testing. For the pilot projects, OWT therefore required every pull request (a proposed code change) to go through AI-enhanced review before it could be merged. Claude Code examined each one for data privacy compliance, medical device regulations, security vulnerabilities and code quality. According to the case study, the system caught potential issues ahead of production, ranging from data protection violations to performance problems that could affect system reliability.